`is not available for this session` is part of a session-creation error message in Claude Managed Agents (beta, header `managed-agents-2026-04-01`). It comes with status 400 and error code `async_tools_unsupported`. The cause is that Anthropic doesn't offer async tools to the caller or for the session's configuration, or that it has stopped offering them. To resolve it, omit the `async_tools` field or contact support.